An attorney reviewing a draft wants to open the exact provision behind each statement that a law requires an assessment, and he worries that a threshold quoted from last year may have moved.

The pia-generation skill in Anthropic's claude-for-legal privacy-legal plugin, which drafts Privacy Impact Assessments (PIAs), gives Claude three instructions for researching the triggers that make an assessment mandatory. Claude is to cite the controlling statute, regulation or regulator guidance with pinpoint references. It is to verify currency, meaning that the cited rule is the one operative now. And it is told: "Flag uncertainty rather than guess."

The skill gives the reason for the currency check: assessment thresholds and definitions shift through new state laws, rulemaking and enforcement guidance. For the reviewer, pinpoint references show where to look, and the flags mark points that remain open. The plugin treats every output as a draft for attorney review.